**Twelve Data: market data for Claude in plain English**

Twelve Data is a connector listed in the Claude marketplace. It gives Claude access to global financial market data through a single AI-powered interface. The listing's summary names three kinds of data, which are real-time prices, 100+ technical indicators and fundamentals, and says they cover stocks, forex, crypto and ETFs (exchange-traded funds).

The person asking needs no API knowledge. An endpoint is the part of an API that serves a particular kind of request, and parameters are the values that specify the request. With Twelve Data, the user describes the need in plain English, and the connector automatically does three things:

1. It selects the right endpoint.
2. It builds the parameters.
3. It returns clean results.

Price data comes in OHLCV form, an abbreviation for open, high, low, close and volume. Both real-time and historical OHLCV prices are offered across 50+ global exchanges, although real-time data is one of the things that Twelve Data's paid plans unlock. Six classes of instrument have price coverage: stocks, forex pairs, cryptocurrencies, ETFs, commodities and bonds. That list is wider than the four in the summary, since it adds commodities and bonds.

On adoption, the marketplace listing states that Twelve Data "is used by thousands of developers, quant researchers, and financial professionals worldwide."